Performing fine-tuning is the step in which the Claude model is retrained on your curated dataset, a collection of original legal documents and corrected summaries. The retraining adjusts the model's weights and parameters. As a result, Claude adapts better to the specific requirements of your legal domain and improves at summarizing documents according to your standards. It is the third of four steps, coming after errors are identified and the dataset is curated, and it is currently available only through Amazon Bedrock.